**Saved answers that stop mid-sentence**

Grace's tutoring app glues streamed text fragments together and stores the result as the agent's answer. On busy days, some stored answers are cut short.

She is saving the wrong thing. In Claude Managed Agents streaming (beta, `managed-agents-2026-04-01`), deltas are best-effort and may stop under load, so the preview is only a scratch buffer. The buffered `agent.message` that follows carries the complete content and is the record to store.

If she also compares preview and final text, she must check ids. Every delta for a message can be shed, and her accumulated snapshot then still holds the previous message. In Python:

```python
def text_of(event):
    if event is None:
        return ""
    return "".join(b.text for b in event.content if b.type == "text")

if ev.type == "agent.message":
    preview = text_of(snapshot) if snapshot and snapshot.id == ev.id else ""
    final = text_of(ev)
```

Here `snapshot` comes from the SDK's `accumulate_managed_agents_event` helper, and `final` is what she saves.